**My manager thinks un-pausing the lead agent will lower our bill. Is cost the payoff?**

*Context: a Claude Fable 5.1 coding agent that farms work out to subagents. We're writing up the case for letting the lead keep going while they run.*

Cost isn't the payoff, so pitch the change on speed. On coding tasks, letting a Claude Fable 5.1 lead agent continue while its subagents run brings down the average time to completion. Quality, token usage and cost all stay similar to a setup in which the lead is made to wait, which means you shouldn't forecast savings, extra spend or better output from it. The gain is also an average: the model often still waits, and the time saved comes from runs where it doesn't.